After-the-change state is what the Activity Feed keeps when a domain entry in a Claude Tag Bundle is added or edited. Suppose an entry gains a second host: the recorded event describes the entry with both hosts in place. A new entry produces `ccr_agent_proxy_rule_created`, and an edited one produces `ccr_agent_proxy_rule_updated`. Nothing is recorded while the organization's Compliance API is off, and with a customer-managed encryption key, detail fields such as `hosts` come back empty. The Claude Tag API itself is in beta, for Claude Enterprise organizations only.